A proxy, load balancer, or gateway placed between Claude Code and the API may return its own HTML page with a 429 status. Versions before v2.1.281 printed all of that page's markup into the error text. From v2.1.281, Claude Code shows the page's title when one exists, such as `Too Many Requests`. In both cases the text follows the `·` in the `Request rejected (429)` error.